**Worked example: removing PowerPoint from a deployed Claude Office add-in**

Suppose an admin used Anthropic's claude-for-msft-365-install plugin to deploy the Claude Office add-in, and the manifest, the XML file uploaded to Microsoft 365 Admin Center, went out with `<Version>` set to `1.0.0.9`. The organization now wants to drop PowerPoint.

*The first edit.* The admin opens `manifest.xml`, finds the `<Host>` element with `Name="Presentation"` in the top-level `<Hosts>` list, and deletes it. Stopping here would leave the manifest inconsistent, because PowerPoint is declared in a second, parallel list under `<VersionOverrides>`. There the marker is `xsi:type="Presentation"`, and the element runs over multiple lines. The admin removes the whole `<Host xsi:type="Presentation">...</Host>` block, so that both declarations are gone.

*The first upload.* The admin validates the file and uploads it without touching the version:

```bash
npx --yes office-addin-manifest validate manifest.xml
```

Admin Center accepts the upload, but nothing changes.

*The diagnosis.* Admin Center keys its cache on `<Id>` plus `<Version>`. The edited file still has the same ID and still says `1.0.0.9`, and a re-upload at the same version is ignored without any error message.

*The fix.* Back in `manifest.xml`, the admin raises the fourth segment of `<Version>`, changing `1.0.0.9` to `1.0.0.10`. The admin then re-validates the file and uploads it again, this time with an ID and version pair that Microsoft 365 has not cached.